Before his team has picked a monitoring vendor, a developer prototyping a language-tutoring bot wants to see what trace data his Claude requests produce, right in the terminal.

The Anthropic Python SDK's OpenTelemetry support allows this with a console exporter, which prints each span (the trace record of one operation) with no observability platform connected. If the app lacks the OpenTelemetry SDK, `pip install opentelemetry-sdk` adds it. He then registers a tracer provider, the object that creates spans and passes them to the exporter, and makes an ordinary call:

```python
from anthropic import Anthropic
from opentelemetry import trace
from opentelemetry.sdk.trace import TracerProvider
from opentelemetry.sdk.trace.export import ConsoleSpanExporter, SimpleSpanProcessor

provider = TracerProvider()
provider.add_span_processor(SimpleSpanProcessor(ConsoleSpanExporter()))
trace.set_tracer_provider(provider)

client = Anthropic()

message = client.messages.create(
    model="claude-opus-5-6",
    max_tokens=1024,
    messages=[{"role": "user", "content": "Hello, Claude"}],
)
print(message.content)
```

One `anthropic.messages.create` span appears in the console.